Traces of an organization's Claude Platform activity begin going to a third-party provider once an admin completes a short Console form. Anthropic delivers them to the endpoint given in that form, following the organization's provider terms and access controls, and from delivery onward the provider keeps the data outside Anthropic. A label is optional; "Acme's observability platform" is an example **Name**. The form is on the OpenTelemetry settings page, https://platform.claude.com/settings/opentelemetry, where **Add destination** opens it and a second click on **Add destination** saves it.